**Why doesn't my Claude Code session have a scratchpad?**

*My coworker's Claude keeps mentioning a scratchpad. Mine never does. We route through Amazon Bedrock on my team, if that matters.*

It does matter. The scratchpad is a per-session directory Claude Code gives Claude for temporary files, and a session gets one only when all three of these conditions hold:

1. You're signed in with a claude.ai account, not an API key.
2. The session uses the Anthropic API, not Amazon Bedrock, Google Cloud's Agent Platform, or Microsoft Foundry.
3. The `enableArtifact` setting isn't set to `false`.

Bedrock fails the second condition, so your sessions have no scratchpad. Failing any single condition is enough: someone on the Anthropic API with an API key, or with `enableArtifact` set to `false`, doesn't get one either.